**Following one CMEK external key config through the activity feed**

To trace what happened to an organization's CMEK external key config, query the Claude Compliance API feed and match entries on the config's tagged ID, which appears in the `external_key_id` string. Four kinds of event carry that field. Creation appears as `org_external_key_created`, a change as `org_external_key_updated`, a check against the customer's KMS as `org_external_key_validated`, and removal as `org_external_key_deleted`. The `activity_types[]` query parameter narrows the feed to chosen types:

```
GET /v1/compliance/activities?activity_types[]=org_external_key_created&activity_types[]=org_external_key_deleted
```